**Why a secret in the add-in URL's query string is exposed**

Every time a Claude for M365 add-in (Excel, PowerPoint, Word, or Outlook) loads, the browser passes the URL's query string to the server, where it ends up in request logs. A URL fragment never leaves the browser. For that reason, admins who still configure the add-in through the manifest URL put six keys in the fragment, after `#` rather than `?`: `mcp_servers`, `inference_headers`, `otlp_headers`, `google_client_secret`, `azure_api_key`, and `gateway_token`. A console warning flags any of them found in the query string, and starting October 19, 2026 the add-in disregards them in that position.